**Troubleshooting: nobody is inspected after switching to Only selected roles**

*Symptom.* Your Claude Enterprise organization uses Inference hooks, which send prompts and tool calls to your AI security server for an allow or deny verdict. After **Inspect** was set to **Only selected roles** under **Limit by role**, the server receives little or no traffic.

*Check your own role first.* If you test as **Owner** or **Primary owner**, your requests aren't inspected. The same goes for members set to **User**. Assigning such a member a selected role changes nothing, because inspection in this mode needs two things together: the member is set to **Custom roles**, and the member is assigned a role that you selected.

*Check that anyone qualifies.* When no member set to **Custom roles** holds a selected role, the inspected population is empty.

*Check broad roles.* A custom role with **Capability access** set to **All capabilities** or **All generally available** gets no special treatment. It counts only after you select it, which you can do in the role selector under **Inspect**.

*Check where the test traffic comes from.* This mode skips requests that have no member behind them. A script that uses an API key won't reach your server, and neither will a Claude Tag conversation in Slack.

*Check the history.* The organization's Activity Feed records changes to **Inspect** and to the inspected roles, so look there if the selection isn't what you remember.